The design-space-explore skill in Anthropic's Claude for Manufacturing plugin treats CAD regeneration failures as normal, not as bugs. Geometry that self-intersects, or a feature that fails to rebuild, happens routinely at the extremes of a parameter range. The skill's examples are a wall thin enough to intersect a rib and a fillet radius too large for the available edge length. When a variant fails this way, the batch is not aborted.